**Q: We route traffic through a corporate proxy, and people on older Claude Desktop builds keep losing their login in the Code tab. Could the proxy be involved?**

It could, on versions before Claude Desktop v5.11492.0. The Code tab keeps a saved sign-in and renews it in the background. In those earlier versions, the Code tab could lose that saved sign-in when a company proxy or gateway answered the background renewal with a JSON error.

Check the Claude Desktop version on the affected computers. If someone with local, WSL, or SSH sessions is asked to sign in again within three weeks, with the same account and organization on the same computer, update any install older than v5.11492.0. If it continues on v5.11492.0 or later, contact support.